A new hire at an outdoor-gear retailer is designing his first customer-facing assistant. He understands the advice to keep common instructions always present and load the rest on demand, but he wants a worked example of the split.

The shopping agent in Anthropic's anthropics/commerce-agents reference implementation supplies one, as described in Anthropic's September 2, 2026 guide to commerce agents. Its system prompt holds grounding, cart and checkout semantics, presentation rules and product search. Five skills, instruction sets that load into the main agent when needed, cover the rest:

- `search-discovery`
- `purchase-research`
- `planning-goals`
- `customer-care`
- `memory-personalization`

The division follows frequency. Loading a skill costs a model turn, so what nearly every session touches stays in the prompt, and the skills carry the long tail of features.